**`generate_prompt_with_cot(schema, query)`**

`generate_prompt_with_cot` is the Python function that builds the chain-of-thought prompt in the Claude Cookbook guide "Text to SQL with Claude" (September 23, 2024). Chain-of-thought prompting asks the model to break a problem into steps. After the schema, the examples and the user's query, the prompt closes with two instructions:

```
Within <thought_process> tags, explain your thought process for creating the SQL query.
Then, within <sql> tags, provide your output SQL query.
```

These lines ask Claude for the explanation first and the query second, each inside its own XML tag, which keeps the reasoning apart from the final SQL.